On Windows, as on macOS, a masked credential file cannot be read inside an Anthropic Sandbox Runtime (srt) sandbox. Windows isolation in srt rests on NTFS access control lists, and those have no way to redirect a read. As a result, `mode: "mask"` ends up the same as `mode: "deny"`: the file gets the DENY entry used for `denyRead`. Both modes belong to the `credentials.files` setting.